In a Claude Managed Agents vault, `injection_location` controlled where the value of an environment variable credential was substituted. Introduced on June 30, 2026, the setting covered three placements: the headers of the agent's outbound requests, the request body, or both. Substitution took place at egress, meaning the point at which the agent's request went out.